**Five levels of thinking, and the one you get by default**

Leave the level unspecified and Claude Sonnet 5.5 (`claude-sonnet-5-5`) thinks at `high`. Two levels sit below that default, `low` and `medium`, and two sit above it, `xhigh` and `max`. Choosing among them changes how hard the model thinks when adaptive thinking is enabled in a Messages API request. The chosen string goes in the `effort` key of `output_config`, as in this Anthropic Python SDK argument:

```python
output_config={"effort": "max"}
```